An `application` user profile is what you create yourself on the whole-application path for Enterprise Frontier Safeguards (EFS) on Claude Platform, when your application has no approved user profile and one of two situations applies. Either the Claude Console didn't ask about your end users, or you turned on EFS with the Admin API. After creating the profile, request EFS approval for it.